**Q: Help, my Java agent keeps resending the same conversation and never reaches an answer. The loop body ends with `runner.setNextParams(...)`. Related?**

Yes. In the Java SDK's beta tool runner for the Claude API, every call to `setNextParams()` inside the loop discards the message just yielded and skips the automatic append. Called unconditionally, it throws away each turn, so the history never advances. Move the call into a specific branch, such as the `max_tokens` stop reason:

```java
for (BetaMessage message : runner) {
    if (BetaStopReason.MAX_TOKENS.equals(message.stopReason().orElse(null))) {
        long current = runner.params().maxTokens();
        if (current >= 8192) {
            break;
        }
        runner.setNextParams(runner.params().toBuilder()
            .maxTokens(Math.min(current * 2, 8192))
            .build());
    }
}
```

Turns that complete normally now fall through. The runner appends them and exits when no tool calls remain.